The JSON schema is the single cached item in a structured outputs request on Claude Platform. Structured outputs are the feature in which a developer sends such a schema and the response follows it. Under the feature's qualified zero data retention (ZDR) terms, the schema may stay cached for up to 24 hours, and that period is measured from the schema's last use. The prompt and Claude's output are not stored. Restrictions apply to Covered Models.